**Why the session token appears twice in an MCP Inspector URL**

A URL that triggers a tool call has to be gated, so the web MCP Inspector requires the session token for that step just as it does for connecting. When one link connects to a server and opens an MCP App's UI widget, the token is therefore the value of two parameters:

```
http://127.0.0.1:6274/?serverUrl=<encoded url>&transport=http&autoConnect=<TOKEN>&openApp=<tool>&appArgs=<base64url(JSON)>&autoOpen=<TOKEN>
```

The tool's arguments travel as JSON encoded in base64url under `appArgs`. The token-gated parameters of this deep link are `autoConnect` and `autoOpen`.